**Unanimous, cumulative, or neither: three fates for a web setting**

Several agents in one Claude Managed Agents (beta) multiagent session may each configure the web search and web fetch tools. Permission to reach a host has to be unanimous, which describes `allowed_domains`: one list that fails to cover the host makes it unreachable. Prohibitions are cumulative, which describes `blocked_domains`: a host blocked by any applicable list is off limits. A fetch size cap or a search locale is not merged with anything, so `max_content_tokens` on `web_fetch` and `user_location` on `web_search` stay outside the combination.